**Q: Upgrading Opus 5.5 → 5.6. Do I lose mid-chat `role: "system"` support on any cloud?**

You can, depending on where you run. Claude Opus 5.6 isn't listed for mid-conversation system messages on Microsoft Foundry (hosted on Azure), where Claude Opus 5.5 is. Claude Opus 5.6 does support them through the Messages API on Amazon Bedrock (bedrock-runtime) with InvokeModel only and not Converse, on Claude Platform on AWS, on Claude Models on Google Cloud (Google managed), and on Microsoft Foundry (hosted on Anthropic). The separate Amazon Bedrock listing, distinct from bedrock-runtime, also names Claude Opus 5.5 but not Claude Opus 5.6. Where your model lacks support, use a supported model or put the instruction in the top-level `system` field.